Installing, upgrading and uninstalling are the three operations on Helm charts (Helm's packages for Kubernetes) that have a tool of their own for Claude to call. The matching names are `install_helm_chart`, `upgrade_helm_chart` and `uninstall_helm_chart`. This trio is part of the Kubernetes MCP Server, an entry in the Claude plugin marketplace on claude.com that connects to a cluster and manages it via kubectl.